Block entries in Claude Tag, meaning Bundle domain entries with the action `{"type": "block"}`, do not by themselves keep Claude's fetch tool or plain HTTP requests away from a host. In an Anthropic-hosted environment, those two kinds of traffic are controlled by the environment's network access setting, while domain entries apply only to requests going through Agent Proxy. To stop both from reaching the blocked host, you must also use an environment that doesn't allow it. Block entries are added through the Claude Tag API, a beta for Claude Enterprise organizations only.